A podcast network has an agent on Claude Fable 5.2 work through its back catalog, fixing episode metadata over hundreds of tool calls. The producer reads only the last message, and it says things like "applied the same fix as the second feed." She has no idea which feed or which fix.

The cause is a gap in context. After long agentic work, the people who read Claude Fable 5.2's final report or handoff usually haven't seen the tool calls or files behind it, so the report has to make sense on its own.

The developer can ask for this in the system prompt. Anthropic offers a block headed `# Communicating clearly` that includes this sentence:

```text
Messages should generally be self-contained: the reader should understand what you mean without having to dig for other context.
```

The developer should make this system prompt change in new conversations only.